Get Agent (Amazon Bedrock), the beta Claude API endpoint for retrieving a Managed Agents agent, is called in Anthropic's example at the regional host `https://bedrock.$AWS_REGION.amazonaws.com`. That request is authenticated with AWS SigV4 signing for the `bedrock` service. Three AWS credentials take part: an access key ID, a secret access key and a session token, and the token is sent in the `x-amz-security-token` header.

```bash
--aws-sigv4 "aws:amz:$AWS_REGION:bedrock" \
--user "$AWS_ACCESS_KEY_ID:$AWS_SECRET_ACCESS_KEY" \
-H "x-amz-security-token: $AWS_SESSION_TOKEN"
```